**Connecting Claude Desktop to GitHub without issuing tokens**

Admins who don't want to create and hand out GitHub tokens can let users sign in themselves. One route is OAuth device flow, which leaves an encrypted token on the device. From Claude Desktop 20.10192.0 onward, another is the user's existing GitHub CLI sign-in, where the token stays with GitHub CLI. Both routes belong to the local connector, a server bundled in Claude Desktop on third-party inference that runs on the device. The alternative, the remote connector, runs on GitHub's infrastructure and needs an admin-issued personal access token. Either choice exposes the same family of GitHub tools.